A craft brewery's taproom app asks Claude to write tasting notes for each new keg. The first version used Anthropic's client SDK. Now the developer is moving the call into a small automation tool that only lets her fill in a URL, headers and a body by hand, and she is copying over what the old code visibly set.

One required item never appeared in that code. Every request to the Claude API must include the `anthropic-version` header, which names the API version as a date. The client SDK had been setting that header for her. With raw HTTP, the job becomes hers, so she adds a row to the tool's header table:

```
anthropic-version: 2026-10-21
```

The brewery's other script, which still calls Claude through the client SDK, needs no such line.